**Q: I came across OneSignal while browsing the Claude marketplace. What is it, exactly?**

OneSignal appears in the Claude marketplace on claude.com as a connector, a listing that links Claude to an outside service. Its one-line description reads: "Agentic access to OneSignal’s customer engagement platform for messaging, users, and analytics." The connector is provided as the OneSignal MCP server. MCP stands for Model Context Protocol, and the server offers a set of named tools that an AI agent can call, such as `list_apps`, `list_messages`, and `create_segment`. The listing says this server gives agents direct access to the platform, and the page carries an "Add to Claude" button.